Marta runs a small dog-grooming shop and keeps her bookings in a paper diary. She wants a tool where clients sign in, their visits are stored, and she can see how busy each month was. She has never written a line of code.

Base44 is a platform made for people in her position. It makes app creation accessible to people who don't write code by turning natural language descriptions into fully functional applications. Marta would describe the booking tool in ordinary sentences, and the platform would produce an app from that description. Apps built this way come with a backend, a database, user logins and analytics, which covers the storing, signing in and monthly counting she had in mind.

Base44 is now part of Wix, and it is the subject of a Claude Platform customer case study.